Python libraries are ruled out when the final equity research report is built under the initiating-coverage skill. Instead, Claude is to read the real .md, .xlsx and .png files and write a .docx file, using the Read tool for the Task 1 and Task 3 markdown, the built-in XLSX skill for the Task 2/3 workbook, and the built-in DOCX skill for the Word output. The step-by-step guidance for this Task 5 work sits in `references/task5-report-assembly.md` in the anthropics/financial-services repository.